**How do I approve or reject a tool call that my Managed Agents session is waiting on?**

In Claude Managed Agents, you answer a paused tool call by sending a `user.tool_confirmation` event. Set `result` to `"allow"` to let the tool run or `"deny"` to reject it:

```json
{ "type": "user.tool_confirmation", "tool_use_id": "sevt_abc123", "result": "allow" }
{ "type": "user.tool_confirmation", "tool_use_id": "sevt_def456", "result": "deny", "deny_message": "Read .env.example instead" }
```

The `tool_use_id` is the event ID (`sevt_...`, not a `toolu_` ID) of the `agent.tool_use`, `agent.mcp_tool_use` or `agent.custom_tool_use` event that triggered the pause. The same event covers calls held by the `always_ask` permission policy and calls that pause under `auto`. Several confirmations can travel in one `events` request.